**Q: My script grabbed the file ID of my Claude Managed Agents report while the session was still running, and the download came back 404. Did the platform delete my file?**

No, the file is still there under a new ID. An agent in Claude Managed Agents writes its output files to `/mnt/session/outputs/`. According to the CMA API reference in Anthropic's launch-your-agent skill, those files are re-finalized under a new `file_id` when the run settles, so an ID captured mid-run can return 404 on the `/content` path.

The reference's rule is to list files only after the session's `status` is `idle`. If a download does return 404, list the session's files again and download using the fresh ID that the listing shows.